The `multiagent` field of a Claude Managed Agents (beta) agent holds its multiagent settings, and `agents.update()` has a rule for each extreme. If the update doesn't include `multiagent` at all, the stored block is kept in full. If the update sends a block whose type differs from the stored type, the entire block is replaced. Sending `multiagent_20261001` to an agent that already has that type falls between the two, and is merged level by level.